A staffing agency's operations director has built a system that pairs temporary workers with open shifts, and he asks in-house counsel whether it can be protected. The write-up describes the pairing rules but no change to how any machine works.

Counsel runs it through `/ip-legal:invention-intake`, from the ip-legal plugin in Anthropic's claude-for-legal repository. Its eligibility screen under § 101, the US test for patentable subject matter, lists red flags (🔴) that include these four:

- a pure business method without technical implementation, such as "a method of pricing widgets more efficiently"
- a mathematical algorithm on its own, even dressed up in pseudocode
- organizing human activity (scheduling, pairing, matching, reviewing) without a technical improvement
- a claim that reads as "do [known thing] on a computer" with no improvement to the computer itself

The director's system fits the third item. The verdict is a first-pass screen, and a registered patent attorney or agent decides.